**Q: We run Claude Managed Agents through Claude Platform on AWS. Last time I looked, in early October 2026, scheduled deployments weren't offered there. Still the case?**

No, that has changed. Scheduled deployments, a Claude Managed Agents feature, became available on Claude Platform on AWS on October 14, 2026. If you checked before that date, you saw the earlier state, and any internal notes saying the feature is missing on that platform need updating.

Keep the platform name straight when you pass this on. The announcement is for Claude Platform on AWS, which Anthropic lists separately from Claude in Amazon Bedrock, so it shouldn't be read as a statement about Bedrock.